All `docker compose` commands in a self-hosted Claude Managed Agents database restore belong in a single, prepared terminal. A stack with its own project name needs that name exported there as `COMPOSE_PROJECT_NAME`. A stack built with additional Compose files needs the complete list exported, and the list must not omit `docker-compose.yml` or an existing `docker-compose.override.yml`. That list goes in `COMPOSE_FILE`, as in `export COMPOSE_FILE=docker-compose.yml:docker-compose.egress.yml`.